In the eval report for a building-inspection summarizer, most site photos appear directly on the page, but a few show up only as small download buttons. The developer suspects broken file paths.

File size explains it. In the hillclimb state schema (v2), which feeds hillclimb's `report.html`, an `Attachment` points to its artifact through `ref`. That value can be a path relative to the flow root (the built-in layout is `.claude/hillclimb/<flow>/`), a `data:` URI, or a URL. When `ref` is a path, files under 2 MB are inlined as `data:` at build time, and larger files become a download chip.

```json
{ "kind": "image", "ref": "inputs/roof-north.jpg" }
```

A 900 KB version of this photo is embedded in the report, while a 6 MB version becomes a chip. Shrinking the large photos below 2 MB before the build gets them inlined.